A refusal from a Claude API safety classifier, a check that runs on requests and responses, arrives as HTTP 200 with `stop_reason` set to `refusal`. Error rates leave these responses out, so an application needs a separate count for them. The recommended monitoring has three steps: log every refusal, log every response served by a fallback model (another model that received the same request), and alert on the gap between those two counts.